**Q: Got a sample collector config for writing Claude Desktop 3P logs to disk?**

This OpenTelemetry Collector configuration uses the contrib distribution's file exporter to write logs from Claude Desktop on third-party (3P) to a folder:

```yaml
exporters:
  file/claude:
    path: /var/log/claude-otlp/logs.jsonl
    # Without rotation, the collector empties the file each time it starts.
    rotation:
      max_megabytes: 100  # start a new file at this size
      max_backups: 0      # no limit on the number of earlier files
      max_days: <days>    # delete earlier files after this many days
service:
  pipelines:
    logs:
      receivers: [otlp]
      exporters: [file/claude]  # plus your existing exporters
```

Replace `<days>` with your retention period, create the folder, then restart the collector. Open the folder only to the collector's account and the people who analyze the files, since the records identify users and can hold content.